**Q: Now that AI makes coding so fast, won't fewer startups fail by shipping something nobody wants?**

Anthropic's Founder's Playbook for AI-native startups predicts the opposite. It cites a figure that 42% of startups failed because they built something nobody wanted, and notes that this was so even before the current era of agentic coding. The guide expects that failure rate to climb. Its reasoning is that agentic coding tools like Claude Code have drastically collapsed the distance between "I have an idea" and "I have a product," which makes it easy to build before checking that people need the thing. The 42% is a cited historical figure, while the climb is the guide's forecast.